Two people set up a furniture retailer's assembly-help bot: one configured SPIRE, the other registered the company with Anthropic. Comparing notes afterwards, they find that the token names one address as its issuer and the Claude Console holds another.

Those values have to be identical. In Workload Identity Federation (WIF) with SPIFFE, the `iss` claim on each JWT-SVID (the workload's signed identity token) must equal the `issuer_url` registered for the federation issuer. In `discovery` mode, where Anthropic reads the keys from a public OIDC discovery document, the right value is the discovery endpoint's public URL.

With SPIRE, the fix is the `jwt_issuer` server setting:

```text
server {
    jwt_issuer = "https://oidc-discovery.prod.example.com"
    # ...
}
```

The federation issuer's `issuer_url` is then registered as `https://oidc-discovery.prod.example.com` too.